**Key elements of a litigation hold template in `/legal-response`**

According to the `/legal-response` skill in Anthropic's Legal Productivity Plugin, a litigation hold (discovery hold) template has six key elements: the matter name and reference number, clear preservation obligations, the scope of preservation (date range, data types, systems, communication types), a prohibition on spoliation, a contact for questions, and an acknowledgment requirement. Spoliation refers to destroying or altering material that is relevant to the matter.